**Writing the handler that issues signed statements**

A developer on a retail inventory product must build the endpoint that their self-hosted Claude Managed Agents server calls before it gets a short-lived model gateway token. To write the request parser, they need to know what arrives.

Under the `oauth_exchange` credential supplier, this endpoint is the assertion callback, and the server sends it a `POST` with a JSON body:

```json
{
  "version": 1,
  "purpose": "inference",
  "session": {
    "id": "sesn_011CZkZAtmR3yMPDzynEDxu7",
    "agent_id": "agent_011CYm1BLqPXpQRk5khsSXrs",
    "environment_id": "env_01595EKxaaTTGwwY3kyXdtbs"
  },
  "principal": {
    "issuer": "https://login.example.com/oauth2/default",
    "subject": "00u1a2b3c4d5e6f7g8h9"
  },
  "request_id": "req_011CSHoEeqs5C35K2UUqR7Fy"
}
```

The top level holds `version`, `purpose`, `session`, `principal`, and `request_id`. Inside `session` are the IDs of the session, its agent, and its environment. The `principal` object identifies the caller that created the session by `issuer` and `subject`. Write the parser so that it ignores any field it doesn't recognize instead of rejecting the request.